**Searching and editing memories as ordinary files**

Finding a remembered note with `grep`, listing memory files with `glob`, or changing one with `edit` works in a self-hosted Claude Managed Agents session the same way as any other file operation, and `read` and `write` apply too. The SDK worker sets this up. When `EnvironmentWorker` in Python, TypeScript or Go mounts a session's memory stores under `/mnt/memory/`, it extends the file tools' `allowed_roots` with each store directory. A store that was attached with `access: "read_only"` goes into `read_only_roots` as well.